"Thanks, that worked!" types a user of a houseplant-care app, and the spinner runs for a surprisingly long time before a one-line reply. The developer adds "answer directly, do not deliberate" to the prompt and sees no improvement. The app uses Claude Fable 5.2 at `high` effort.

This is expected behavior. Effort sets how much the model thinks, and at `high` and above Claude Fable 5.2 thinks before almost every reply, even a reply to a greeting. The prompt workaround is a known dead end: in Anthropic's testing, an instruction to answer directly without deliberating didn't stop Claude Fable 5.2 from thinking at `medium` and above.

What helps is a lower effort for the turns where basic requests are slow or costly. The developer sends greetings and thank-yous at a lower level and keeps `high` for difficult plant diagnoses.